**New to this. What does "COBOL modernization" actually mean?**

It means updating legacy COBOL applications while preserving the decades of business logic embedded in them. Anthropic's article "COBOL Modernization with AI: Breaking the Cost Barrier" lists four ways to do the update: rehost the application on new infrastructure, refactor the code, rewrite it in a modern language like Java, or replace the system entirely. Whichever route is chosen, the business logic has to survive. Historically the barrier has been cost, and Anthropic traces that cost to one step in particular: understanding what the code does is the most expensive part of the job.